`litigation-legal` is the Claude for Legal plugin that Anthropic's QUICKSTART.md lists for litigators, whether in-house or at a firm, and its first command is `/litigation-legal:matter-intake`. Two other plugins in the same collection cover neighboring roles. `regulatory-legal` is for regulatory and compliance counsel, who start with `/regulatory-legal:reg-feed-watcher`. `ai-governance-legal` is for AI governance leads, who start with `/ai-governance-legal:use-case-triage`.